A witness will face questions about unfavorable facts regardless, so counsel should get its version first, confront the witness with documents, and learn how the damaging ones will be explained. Before that confrontation, the favorable ground is secured: key facts from the plugin's `CLAUDE.md` configuration that the witness can establish, and documents supporting the case theory that the witness authored or received. This ordering of good facts before bad facts appears in `deposition-prep`, a skill in the litigation-legal plugin of Anthropic's claude-for-legal repository.